Beekeepers using a hive journal app ask whether today suits an inspection. The app has a weather lookup, and its developer wants to see the complete exchange with Claude in the Anthropic Python SDK before writing anything.

A function that the app runs itself is a client tool, and its round trip takes two requests. Here `tools` holds a `get_weather` definition with an `input_schema`, and `messages` holds the user's question:

```python
response = client.messages.create(
    model="claude-opus-5-6",
    max_tokens=1024,
    tools=tools,
    tool_choice={"type": "auto", "disable_parallel_tool_use": True},
    messages=messages,
)
tool_use = next(block for block in response.content if block.type == "tool_use")

weather = "15 degrees Celsius, partly cloudy"  # the app's lookup goes here
messages += [
    {"role": "assistant", "content": response.content},
    {
        "role": "user",
        "content": [
            {"type": "tool_result", "tool_use_id": tool_use.id, "content": weather}
        ],
    },
]
followup = client.messages.create(
    model="claude-opus-5-6",
    max_tokens=1024,
    tools=tools,
    tool_choice={"type": "auto", "disable_parallel_tool_use": True},
    messages=messages,
)
final_text = next(block for block in followup.content if block.type == "text")
print(final_text.text)
```

The first call yields the `tool_use` block, the app runs the tool, and the second call repeats the same tools. The answer sits in the `"text"` block. The `tool_choice` setting asks for at most one call per turn.